Setting up dynamic workflows on a Claude Managed Agents (beta) agent takes two steps, and the configuration switch is only the first. That switch grants the ability to start runs:

```typescript
multiagent: { type: "multiagent_20261001", workflows: { type: "enabled" } },
```

The second step is prompting the agent to act on that ability. Because the agent itself decides whether a task becomes a run, it needs guidance on which tasks qualify. For that reason, every agent with workflows turned on should carry a when-to-start-a-run line in its system prompt.